Job postings scraped by a hiring board arrive in messy formats, and a developer cleans them up in a weekend run on Claude Sonnet 4.6. The run has grown to 80 million input tokens and 6 million output tokens, and the developer wants to lower the bill.

The Message Batches API fits, since it processes requests asynchronously and charges half the standard prices. The model version then sets the rate. In batches, Claude Sonnet 4.6 costs $1.50 per MTok (million tokens) of input and $7.50 per MTok of output. Claude Sonnet 5.6, Claude Sonnet 5.5 and Claude Sonnet 5 each cost $1 for input and $5 for output.

For this workload that is $120 + $45 = $165 on Claude Sonnet 4.6, against $80 + $30 = $110 on any of the three Sonnet 5 versions.